**Reading one page versus reading all pages in the Admin API SDKs**

The Claude Admin API manages an Anthropic organization itself: its members, invites, workspaces and API keys. Its list endpoints return results in pages, and a developer who wants every member has to keep fetching until the pages run out. An SDK that does this fetching on the caller's behalf is said to auto-page.

At the HTTP level nothing is automatic. A request such as `GET /v1/organizations/users?limit=10`, sent with curl or any raw HTTP client, comes back with a single page. Later pages are reached through cursor pagination.

Python hides this work inside its iterator. Looping over the result pulls in further pages as needed, which means `limit=10` describes the size of each page and places no ceiling on the total:

```python
for user in client.beta.organization.users.list(limit=10):
    print(user.email)
```

Three other SDKs make the caller choose between the full list and a single page.

In PHP, the call is `$client->beta->organization->users->list(limit: 10)`. From version 0.55.0 onward, `->pagingEachItem()` walks across pages. `->getItems()` hands back one page only.

Ruby spells the call `client.beta.organization.users.list(limit: 10)`. Its `.auto_paging_each` method covers every page, and its `.data` attribute contains just one.

Rust needs the `admin` feature first, added with `cargo add anthropic --features admin`. The call is then `client.beta().organization().users().list(UserListParams::new().limit(10))`. Chaining `.auto_pager()` pages automatically, whereas `.await` resolves to a single page.